**We deploy across a few clouds, and I keep mixing up the Claude Opus 4.5 names. What do Google Cloud, Microsoft Foundry and Claude Platform on AWS each expect?**

Google Cloud is the confusing one, because it has two offerings with different IDs for Claude Opus 4.5. The Google managed offering puts an `@` before the date, while the Anthropic managed offering uses a hyphen, matching the Claude API model ID. Microsoft Foundry and Claude Platform on AWS both take the undated form.

| Platform | Claude Opus 4.5 model ID |
| :-- | :-- |
| Claude Models on Google Cloud (Google managed) | `claude-opus-4-5@20251101` |
| Claude Models on Google Cloud (Anthropic managed) | `claude-opus-4-5-20251101` |
| Microsoft Foundry | `claude-opus-4-5` |
| Claude Platform on AWS | `claude-opus-4-5` |

Check which Google Cloud offering you use before copying an ID into configuration.